**New to this: we used another tunnel's ID and tokens in our Claude Enterprise MCP tunnel install. After the fix, who revokes what on that other tunnel?**

An Owner or Primary Owner handles it in claude.ai, opening the wrong tunnel's page from **Organization settings > Tunnels**. Two kinds of credential come off there. First are the tokens that your corrected install, and any hosts added to it, used on that tunnel. Second is the certificate authority (CA) whose fingerprint matches your install's.

The CA is exempt if you're keeping it, which you do when another install on the wrong tunnel prints the same fingerprint. Tokens still used by one of that tunnel's installs also stay. For research preview tunnels, all of this assumes release 3.0.0 or later.